# Worked example: verifying a Claude Code gateway rollout from Bash

Priya has finished distributing LLM gateway settings for Claude Code. The gateway, which forwards developer requests to the model provider, serves the Anthropic Messages API at `https://llm-gateway.example.com`. She borrows a developer laptop for the test, because running it on the gateway host would skip the network path developers use.

Her first step is a streaming request, since one call exercises the endpoint, streaming pass-through and model routing together:

```bash
curl -N -X POST "https://llm-gateway.example.com/v1/messages" \
  -H "Authorization: Bearer <developer-key>" \
  -H "anthropic-version: 2023-06-01" \
  -H "content-type: application/json" \
  -d '{"model": "claude-sonnet-4-6", "max_tokens": 16, "stream": true, "messages": [{"role": "user", "content": "count to 3"}]}'
```

She watches the timing of the output. The `data:` lines show up incrementally, which is the passing result. Had there been a pause followed by the entire response in one piece, the gateway would be buffering, and buffering stalls Claude Code. She then changes the `model` value and sends the request again for every other model name developers use.

Next she starts `claude` and sends a message. Her organization uses fast mode, so she also runs `/fast` to see whether it reports fast mode as unavailable or disabled. An organization that doesn't use fast mode can leave this step out.

Last, she opens the gateway's logs and finds the message she sent. The credential on the entry tells her which developer made the request, and the `x-claude-code-session-id` header lets her group the requests that belong to one session.